Claude Sonnet 5.6 can be reached through six platforms, and its model ID takes one of two forms depending on which one handles the call.

| Platform | Model ID |
| :-- | :-- |
| Claude API | `claude-sonnet-5-6` |
| Microsoft Foundry | `claude-sonnet-5-6` |
| Claude Platform on AWS | `claude-sonnet-5-6` |
| Claude Models on Google Cloud (Google managed) | `claude-sonnet-5-6` |
| Claude Models on Google Cloud (Anthropic managed) | `claude-sonnet-5-6` |
| Amazon Bedrock (bedrock-runtime) | `global.anthropic.claude-sonnet-5-6` |

The `global.anthropic.` prefix in the last row belongs to Amazon Bedrock alone.